Tobias, a platform engineer, wants to tell his manager how much review activity Code Review produced and what it cost. He has spent twenty minutes scrolling through the Claude Code analytics dashboard at claude.ai/analytics/claude-code, where he finds accepted lines of code, daily active users and a leaderboard, but not the review figures he came for.

He is looking in the wrong dashboard. Code Review has a dashboard of its own, and that is the place to see review activity and review spend. It is separate from the two Claude Code analytics dashboards: the one at claude.ai/analytics/claude-code for Claude for Teams and Claude for Enterprise plans, and the one at platform.claude.com/claude-code for API customers on the Claude Console. For his report, Tobias takes the numbers from the Code Review dashboard.